`stream=True` on `messages.parse()` had no streaming effect in the `anthropic` Python SDK 0.x, and version 1.x removes the argument altogether. `beta.messages.parse()` loses it too. For a call that passed `stream=False`, deleting the argument is the entire fix.

```python
# 0.x
result = client.messages.parse(..., output_format=Order, stream=False)

# 1.x
result = client.messages.parse(..., output_format=Order)
```

Here `Order` is a Pydantic model. Calls that need real streaming move to `client.messages.stream()`.